**The message thread helper's defaults for errors**

The SDK message thread helper manages a message thread (beta), a Claude conversation stored briefly on the server. Created without `continue_unthreaded`, it hands two errors to the calling code: `thread_unsupported_request`, and `thread_fingerprint_mismatch`, the 400 returned when a fixed field such as `model` or `tool_choice` differs from earlier requests. It also keeps trying to thread a conversation that the API can't store, so that conversation is replayed, meaning sent in full, on every turn. This Python helper (`anthropic` 2.2.0 or later) has those defaults:

```python
thread = client.beta.messages.thread(model="claude-opus-5-6", max_tokens=16000)
```